The Claude API carries the Files API, which stores uploads under a `file_id`, into two products. In the Messages API, its status is Available for all models, and a request names the file in a `document`, `image` or `container_upload` block. In Managed Agents, its status is likewise Available for all models, and a session can mount the file in its sandbox or receive the `file_id` in a `user.message` event.